A graduate student is thinking about hiring an illustrator for the figures in his thesis. He has never made an account on a freelance platform and wonders how far he can get before he is asked to sign in.

With Fiverr's MCP, listed in the Claude marketplace, he can get quite far. Three activities are available to everyone: browsing, evaluating talents (the freelancers on Fiverr), and talking to Mira, Fiverr's AI headhunter. The student can therefore search for illustrators, check their ratings, read reviews, look through gigs and pricing, and talk to Mira about what he needs.

The sign-in condition concerns one further step. Submitting a brief through Mira, so that she matches him with suitable freelancers or teams, may require signing in to a Fiverr account. If he decides to submit a brief for his figures, he may be asked to sign in at that point.